**Q: My Claude Agent SDK `PreToolUse` hook, matched on `Write|Edit`, uses the check below to deny changes to `.env` files. A teammate on Windows says `C:\project\.env` got edited anyway. Is it a capitalization problem?**

```python
file_path = input_data["tool_input"].get("file_path", "")
file_name = file_path.split("/")[-1]
if file_name.lower() == ".env":
    ...  # return permissionDecision "deny"
```

Letter case isn't the cause. Because the name is lowercased, the hook denies Write or Edit calls whose `file_path` ends in `/.env` in any letter case. The cause is the path separator. On Windows, `file_path` uses backslashes, and this check splits only on `/`. The path `C:\project\.env` contains no forward slash, so `file_name` is the whole path and never equals `.env`. The hook therefore doesn't block a Write or Edit call to that file.